**Q:** I always get stuck on the very first sentence of a post. Does Anthropic's marketing plugin have anything for openings?

**A:** Six hook formulas for opening lines appear in the `content-creation` skill of the marketing plugin, in Anthropic's knowledge-work-plugins repository. They are a surprising statistic, a contrarian statement, a question, a scenario, a bold claim and a story opening. A sample sentence illustrates each one. The contrarian sample reads "The best marketing campaigns start with saying no to most channels." The question sample is "When was the last time a marketing email actually changed what you bought?" For the scenario, the skill offers "Imagine launching a campaign and knowing, before it goes live, which messages will land."